The Messages API is the only place where parallel tool use, meaning several tool calls in one Claude response, can be switched off. It starts enabled, and setting `disable_parallel_tool_use: true` inside the `tool_choice` object turns it off. The flag is not a top-level request parameter. With the `auto` type, Claude then calls at most one tool per response. This Python SDK argument goes into `client.messages.create`:

```python
tool_choice={"type": "auto", "disable_parallel_tool_use": True},
```

Managed Agents, where parallel tool use is in beta, keeps the feature always on.